**`token_endpoint` polling in device-code bootstrap mode**

`token_endpoint` is the URL that Claude Desktop polls while a user approves a device-code sign-in to a bootstrap server. Each poll carries `grant_type=urn:ietf:params:oauth:grant-type:device_code` and the `device_code`. Until approval, the server answers:

```json
{"error":"authorization_pending"}
```

After approval, it returns the token:

```json
{ "access_token": "eyJhbGciOiJSUzI1NiIs...", "expires_in": 3600 }
```

When `GET <bootstrapUrl>` then arrives with a valid bearer, the server identifies the user from the token claims and returns that user's configuration.